A scrum master planning the next sprint hears that a wireless carrier builds parts of its app "three times faster" and wants to know what that means in days and which work it covers. The claim comes from Anthropic's December 17, 2026 article on T-Mobile. It concerns NexCode, T-Mobile's in-house AI development platform, in which Claude helps turn requirements and designs into code and unit tests and reviews new code as it is written. According to the article, T-Mobile engineers using NexCode accelerated screen and analytics development by 3x, so work that previously took about three days took about one. The 3x figure applies to screen and analytics development. A different number covers delivery of new features in T-Mobile's T-Life app, whose speed the article said had doubled.